**Sharing an environment versus making it the default**

Making a Claude Code cloud environment available to everyone in a Team or Enterprise organization, whether by creating it on the **Cloud environments** page or by sharing a personal one, is a different step from deciding which environment members get when they haven't selected any. That second decision also belongs to Owners. They set the organization's default environment at claude.ai/admin-settings/claude-code.